Code that parses Claude API responses cannot assume a thinking block will be present, and it cannot assume one will be absent. During a tool loop, reasoning may show up before Claude's first call, following any tool result, or at no point. One response having thinking tells you nothing certain about the next, because the decision about whether to think is made fresh for every request. That fresh decision is how adaptive thinking works on Claude Platform.